A beekeeping advice site renders Claude's answers with footnotes by looping over the reply and reading each part's references. The loop crashes on the very first part, a lead-in phrase that has no references at all.

Once citations are enabled in a Claude API request, the answer is divided among several `text` blocks in `content`. A block that states a supported claim, such as "the grass is green", includes a `citations` array. Connecting blocks, such as "According to the document, " or " and ", come as just `type` and `text`, without that field.

The renderer has to print every block and treat citations as optional. In Python, with the JSON response parsed into a dict called `body`:

```python
for block in body["content"]:
    print(block["text"], end="")
    for citation in block.get("citations", []):
        footnotes.append(citation["cited_text"])
```

Skipping the uncited blocks would remove the words that join the claims into sentences.